During a long bug-triage afternoon, a QA lead asks Claude Code about a dozen issues one after another. Clickable links to those issues appear under the input box, yet the link for the first issue she discussed has vanished, and she wonders whether her configuration broke.

Nothing is wrong. Those links are footer badges from the `footerLinksRegexes` setting, which lives in user or managed settings and matches regexes against tool results and Claude's responses. Claude Code renders at most 5 badges. Once five are showing, a newer match displaces the oldest badge, so the footer holds her recent matches and drops the earlier ones.

Running `/clear` removes the badges altogether. If she clears before moving to a new batch of issues, she should expect the existing links to disappear from the footer.